An environmental science student is writing about the air in her city and finds a single summary score too coarse. She needs to see which individual pollutants are present and at what concentrations.

The Tomorrow.io Weather MCP App for Claude has a widget for this, called Pollutant Breakdown. It shows detailed concentrations of six pollutants: PM2.5, PM10, O₃, NO₂, CO, and SO₂. It is separate from the same app's Air Quality Index (AQI) widget, which shows current air quality alongside weather. The student asks about pollutant levels for her city in a Claude conversation. The app's marketplace listing says Claude renders the right widget automatically, and that each widget draws on real-time data from Tomorrow.io's global weather intelligence platform for any location the user names.